While studying how her literature-review agent makes decisions, Mei-Lin, a research assistant, wants to see the step-by-step thinking of the stronger model that her agent turns to for help. She plans to try a different model for that role, one whose answers show up as readable text, expecting the thinking to come along with them.

Switching will not reveal it. Her agent uses an advisor in Claude Managed Agents (beta header `managed-agents-2026-04-01`): a `{"type": "advisor", "model": ...}` entry in the `multiagent` roster that the working model consults mid-turn. Anthropic's policy decides per advisor model whether developers see the advice as text or as `[{"type": "redacted"}]` placeholders. Under either policy, the advisor's own reasoning is never delivered; only its final text is. The most Mei-Lin can read is that final guidance, and only from an advisor model whose output the policy does not withhold.